An application that has only just launched a minutes-long job has no outcome to give Claude yet, but it can still reply at once. On the Messages API with Claude Opus 4.8 or a newer model, it answers the custom tool call in the next `user` message with a block that says the work has started:

```json
{ "type": "tool_result", "tool_use_id": "toolu_01", "content": "Started job 12. The tests are still running.", "status": "running" }
```

A `tool_result` with `"status": "running"` is called a running result, and sending it first is what makes the call async. The request's `tools` must include the wait tool. For tools that return in seconds, an ordinary result is simpler.